# How to Turn the Claude Cowork Built-in Browser On or Off

The built-in browser is Claude's own browser for web tasks in Claude Cowork. On Team and Enterprise plans, a single organization setting named **Built-in browser** controls it.

## Know the starting state

- **Team plans:** the built-in browser is on by default as it rolls out.
- **Enterprise plans:** it is off by default at launch. Starting September 10, 2026, it turns on by default unless the organization has turned it off.

## Change the setting

1. Sign in to Claude as an Owner or Primary Owner.
2. In Organization settings, find **Built-in browser** and turn it on or off.

The rollout is gradual, so the setting may be missing from Organization settings until the rollout reaches your organization.

## Where it works when it is on

The built-in browser runs in the Claude Desktop app on macOS, Windows, and Linux (beta). Cowork on web or mobile can also use it when the desktop app is online.

## What turning it off covers

With the setting off, users can't open the built-in browser and Claude can't use it. Two other browser features are unaffected:

- Claude in Chrome, the extension that lets Claude work in a user's own Chrome browser.
- The browser in Claude Code.

An owner who switches off **Built-in browser** has removed only the Cowork built-in browser, and the other two remain in whatever state they were in before.